**Q: I already own my home and my mortgage is coming up for renewal. Ratehub Mortgage in Claude isn't just for first-time buyers, correct?**

Correct. The Claude marketplace listing for the Ratehub Mortgage plugin names three groups of users in Canada: first-time home buyers, people renewing their mortgage and people refinancing. A homeowner facing renewal is therefore part of the intended audience, and the plugin includes a tool called `get_renewal_rates` alongside `get_purchase_rates` and `get_refinance_rates`. For all three groups, the listing says that the plugin compares real-time mortgage rates to help save time and money.